"Personal" is a label that Claude Academy, Anthropic's learning site, puts on certain courses. It appears when two conditions hold: the learner took the course while signed in with a personal Claude account, and the learner is also a member of a Team or Enterprise organization. A course carrying this label doesn't count toward that organization.